A release channel in Claude Desktop determines which version the app receives when it updates. Claude for Mac and Claude for Windows offer two:

- **Stable** is the default. It gets new versions less often and after more testing, which makes it more reliable. Fixes and new features can show up a few days later than on Latest.
- **Latest** gets a new version about once a day. Fixes and new features arrive sooner, but it can be less reliable than Stable.

Release channels aren't available on Linux.